The `tags` map from Get Project Tags follows three rules about what it contains. Archived tag keys are included. A key for which the project has no value is absent. When the project has no tags, the map is an empty object. Get Project Tags is a Claude Admin API endpoint within the project tags beta for eligible Claude Enterprise organizations.